**Q: I'd love to show a little heat map, or maybe even a game board, from my Claude Code mod. Can a terminal pane do anything like that?**

It can, with the `Raster` element. A `Raster` is a grid of colored character cells, and the terminal draws it. Each cell holds a character in a color, so a cell filled with `█` looks like a solid colored block. That makes it a fit for a heat map, a sparkline, or a game board. A grid of two rows by three columns, for instance, can show green, amber, and red blocks above green, green, and amber ones. For graphics in a terminal pane, choose it over `Svg`, which draws in the Desktop app and the VS Code extension; a terminal pane that returns only an `Svg` opens empty.